**Onboarding note for a Go and Java team adding a `write_file` tool for Claude**

Welcome aboard. Our agent streams Claude API responses, and its `write_file` tool takes `path` and `contents`. We want those contents to stream as they are generated, which is what eager input streaming does.

In the Go, Java, Ruby, C# and PHP SDKs the switch is a field on the tool param type. Its spelling depends on the language: `EagerInputStreaming`, `.eagerInputStreaming(true)`, `'eagerInputStreaming' => true` or `eager_input_streaming:`. A Ruby `BaseTool` has its own form, `tool_options eager_input_streaming: true`.

Before you set it, look at how your tool is defined for the Tool Runner (beta). Go's struct tags and Java's annotated classes do not stop input that lacks a required field, and Ruby's `BaseTool` behaves the same way. A call with `path` and no `contents` can reach `run`. TypeScript's `betaTool()` and PHP's `BetaRunnableTool` are looser still, because `run` gets whatever was parsed. For any of these five, either validate the input inside `run` or keep the option off for that tool.

When you compare notes with our Python and TypeScript colleagues, know that a quiet log proves little there. Those two SDKs accumulate `partial_json` with a tolerant parser: an unescaped inner quote closes the string early, trailing garbage is discarded, and often no exception appears. What they see is a shortened object.

You may hear that eager streaming causes broken parameters. It does not. Under the buffered default, the server would deliver the same broken parameter as a single string value. Eager mode moves that failure to our code.